To keep a task's wording the same for Groups A, B and C, the worksheet references it instead of retyping it. Task N is inserted as `{"type": "from_shared", "key": "tN", "label": "N"}` with a workspace block after it, and answer boxes are left out because room for writing appears automatically. The glossary works the same way through `from_shared: vocabulary`: the renderer lays out terms and meanings, so no table of pipe characters belongs in a `text` field. Material for one tier only, like Above's "Go further", sits under a heading of its own. The `k12-lesson-differentiation` skill builds its English language arts worksheets this way.